A developer adapting a review workflow for his employer, a regional insurer, has two questions. Will Claude follow the instruction files as they are written, and will the lookups run one after another?

The implementation requirements of the prior-auth-review-skill in Anthropic's anthropics/healthcare repository address both. On the first, the skill says: "Don't execute from memory. Read the actual subskill markdown file and follow instructions." Those files are `references/01-intake-assessment.md` and `references/02-decision-notification.md`.

On the second, the skill tells Claude to execute three MCP connector calls in parallel during Subskill 1, Intake & Assessment, for optimal performance. The NPI connector verifies the healthcare provider, the ICD-10 connector validates diagnosis codes, and the CMS Coverage connector looks up Medicare coverage policies.